**deposition-prep's options for an outside destination**

The deposition-prep skill in Anthropic's litigation-legal plugin specifies what Claude should do when an output's named destination looks outside the privilege circle, as a public channel or a company-wide list would. Claude flags the problem and offers three choices: (a) the privileged version for legal only, (b) a sanitized version for the broader channel, or (c) both. The skill warns against silently applying a privileged header and then helping paste the output somewhere the header won't protect it.